**Q: I set `previewFormat` in the TypeScript Claude Agent SDK, so every option should have a `preview`, right? My renderer crashed on a yes/no question and I figured it was a bug.**

That's expected behavior. Setting `toolConfig.askUserQuestion.previewFormat` enables previews for `AskUserQuestion`, the tool Claude uses to ask clarifying questions, but it doesn't guarantee one on each option. Claude adds `preview` where seeing the alternatives helps, as with layout choices or color schemes. It omits the field where a visual adds nothing, as with yes/no confirmations or text-only choices.

The fix is to check for `undefined` before rendering:

```typescript
options.forEach((opt: any) => {
  console.log(`${opt.label} - ${opt.description}`);
  if (opt.preview !== undefined) {
    // render opt.preview
  }
});
```

Here `options` is one question's `options` array from `input.questions`.